**Handling a call to a tool that does not exist**

If Claude calls a tool that the application never defined, a hand-written Messages API loop can report the mistake as a tool result so the model has a chance to recover. The Claude Cookbook's manual zoom-tool loop, written with the Python SDK, replies with a result flagged as an error:

```python
{
    "type": "tool_result",
    "tool_use_id": block.id,
    "content": f"Unknown tool: {block.name}",
    "is_error": True,
}
```

Detecting the case requires explicit dispatch, in which every known tool is routed to its own handler and anything else gets this reply. The field the loop dispatches on is `block.name`.